**Worked example: telling sample data from real history in anthropics/oncall-kit**

Suppose a reader browsing Anthropic's On-Call Kit repository, anthropics/oncall-kit, opens a file that looks like an incident report and wants to know whether it records something that occurred. The file is `test-fixtures/corpus/postmortems/PM-INC-2037.md`, and this is its full text:

```markdown
<!-- Copyright 2026 Anthropic PBC -->
<!-- SPDX-License-Identifier: Apache-2.0 -->

# Postmortem: INC-2037 canary skipped (FICTIONAL)

Pipeline bug skipped canary; bad build went wide. Fixed the gate;
added canary-required check. Kai owned; release-eng reviewed.
```

Two clues settle the question. The path begins with `test-fixtures`, which marks the file as test material, and the title ends with the word FICTIONAL in capitals. The skipped canary, the bad build and the owner called Kai are all invented, so the postmortem describes no real outage and no real people.

Real incidents enter the picture when a team adopts the kit. According to the README, a guided setup reads the team's past incidents and drafts playbooks from them, so the playbooks are not written from scratch.

The kit's instructions to Claude take the form of skills. A skill is a markdown instruction file that tells Claude how to do one job, such as triaging an alert or writing a handoff, and teams review and change skills like code. No skill names a specific vendor. Skills refer instead to capabilities, such as the metrics source, the log store, the pager and the code host, and one generated file, `STACK.md`, maps each capability to the tool that the channel has connected. Replacing Datadog with Grafana, or PagerDuty with Opsgenie, changes no skill. The README also states that the kit is a reference implementation that is not maintained and does not accept contributions.